To understand why a sourdough-baking assistant changed its advice, a developer builds a viewer that shows what the agent has saved and how those notes looked earlier. She wonders how many permissions the viewer requires.

Reading within a known Claude Managed Agents memory store takes one IAM action on Claude Platform on AWS. `GetMemoryStore` authorizes `GET /v1/memory_stores/{id}` and `GET` on `/memories`, `/memories/{id}`, `/memory_versions` and `/memory_versions/{id}` beneath it. Four other actions map to one route apiece:

```text
CreateMemoryStore   POST   /v1/memory_stores
ListMemoryStores    GET    /v1/memory_stores
ArchiveMemoryStore  POST   /v1/memory_stores/{id}/archive
DeleteMemoryStore   DELETE /v1/memory_stores/{id}
```

The viewer gets `aws-external-anthropic:GetMemoryStore`, plus `aws-external-anthropic:ListMemoryStores` if it offers a picker of stores. AWS CloudTrail treats every memory store route as a Data event.